Nothing has been accepted yet at a network-outage ticket summarizer, which calls Claude Models on Google Cloud (Google managed). Regional carriers that aren't eligible for zero data retention (ZDR) use a project that's already linked to the company, and the team would rather leave them there than build a new one.

That is possible before the Platform Zero Data Retention terms are accepted. The company asks its Anthropic account team to keep ZDR off the linked project that these requests use. The whole project then has to meet the 30-day data retention requirement of the models that it uses, so the team checks what else runs in it.

The admin waits for the account team's confirmation and accepts the terms only then. Accepting first is risky: ZDR can cover every linked project, the company can't undo it, and the account team might not be able to.